Version 3 of a subtitle-editing assistant rewrites its system prompt. The team has long editing sessions still open, some of which last succeeded under version 2, and someone proposes resetting them all to version 1 "to be safe".

On Claude API models with preserved thinking, such as Claude Sonnet 5.6, a release that alters `system` or `tools` is a change inside every running conversation. A fix that makes the code append-only can count as one too.

Each open session should keep receiving the `system` and `tools` from its last successful request. Its newest thinking was produced after that version, so rolling back to version 1 would invalidate it.

Safety changes still need to reach open sessions. Deliver those by appending a `tool_removal` block (in a system message, with the applicable beta header) or a system message with the new instruction.